A ferry operator has Claude sort passenger feedback in bulk. Its Go script sleeps for a fixed hour and then tries to collect the answers, which wastes time on quick days and is too early on slow ones.

Most Message Batches API batches complete within 1 hour, but the maximum is 24 hours, so a fixed wait fits neither case. Polling does: the script asks for the batch's state repeatedly and stops when it has ended. With the Go SDK, where `batch` came from `client.Messages.Batches.New`:

```go
for {
    batch, err = client.Messages.Batches.Get(ctx, batch.ID, anthropic.MessageBatchGetParams{})
    if err != nil {
        log.Fatal(err)
    }
    if batch.ProcessingStatus == anthropic.MessageBatchProcessingStatusEnded {
        break
    }
    fmt.Println("processing:", batch.RequestCounts.Processing)
    time.Sleep(60 * time.Second)
}
```

`batch.RequestCounts.Processing` gives the operations team a progress number once a minute. After the loop exits, the script reads the results.